**Q: `httpx2` keeps coming up in connection with our Claude integration. Is that a typo for `httpx`, or something the Python SDK really depends on?**

It is real. Since version 1.0, the `anthropic` Python package, the SDK for the Claude API, is built on the `httpx2` HTTP library and not on `httpx`. The two are separate packages.

One direct consequence is that `anthropic.Timeout` is `httpx2.Timeout`: the same class under two names. You can therefore configure timeouts without importing any HTTP library:

```python
import anthropic

client = anthropic.Anthropic(
    timeout=anthropic.Timeout(60.0, read=5.0, write=10.0, connect=2.0),
)
```

An object from the `httpx` package, such as `httpx.Timeout`, is rejected or fails at request time.